# MCP servers and Claude Code

The Model Context Protocol (MCP) is the protocol through which Claude Code connects to external services. It has two sides: an MCP client, which makes the connections, and MCP servers, which the client connects to. Claude Code has the client built in, so extending Claude Code is a matter of connecting servers to it. Developers do this to expand its functionality and to customize their development workflow.

## What a server contributes

Each MCP server can provide three kinds of things: tools, prompts and resources. All three extend what Claude can do inside Claude Code. The client can be connected to more than one server, and each server can call its own outside service.

## Existing servers and custom servers

A server can be one that already exists or one that you write yourself.

Among the existing ones, `firecrawl-mcp-server` adds web scraping capabilities. A developer who wants Claude to scrape websites during a Claude Code session would connect that server.

A custom server suits a need that is specific to you, and it can give Claude Code an entirely new capability. Document conversion is one example. A custom server can hold a tool named `document_path_to_markdown`, and with that server connected, Claude can read PDF and Word documents and convert them to markdown format.

## Review questions

1. Which side of MCP is built into Claude Code? The client.
2. What can an MCP server provide? Tools, prompts and resources.
3. Which existing server gives Claude web scraping? `firecrawl-mcp-server`.
4. How can Claude Code gain a capability such as converting Word files to markdown? Through a custom MCP server that provides a conversion tool.